The error handler in a dog-walking marketplace's back office maps each failure of its agent's memory tidy-up to a friendly message, and it throws an exception on anything it has no message for.

That tidy-up is a dream in Claude Managed Agents, a research preview feature on the Claude API that turns a memory store and past sessions into a reorganized store. Two general values belong in the map. An `error.type` of `timeout` means the pipeline exceeded its runtime budget. An `error.type` of `internal_error` means the pipeline failed in a way that has no classification.

The documented error types are a non-exhaustive list, so a dream can report a value the handler has never seen. It needs a default branch that records the raw `error.type` and shows a generic message, kept apart from `internal_error`, which is one specific value.